Open a fresh PowerShell window before logging out of Anthropic's `ant` CLI. From version 2.9.0, logout revokes the tokens at the profile's saved `base_url` or else at `ANTHROPIC_BASE_URL`, so a proxy or gateway set in that variable could receive them. The `env -u` prefix that solves this elsewhere isn't available, since PowerShell lacks `env`. The replacement removes the variable from the window you type it in, which is why a new window is the right place for it: `$env:ANTHROPIC_BASE_URL = $null; ant auth logout`.